**Questions and answers: "Build your AI fluency" on Claude Academy**

**Where is "Build your AI fluency" found?**
It is one of the two parts of Claude Academy's "Claude for personal use" collection. The other part is called "Start here."

**What does each part contain?**
"Build your AI fluency" has two offerings: AI Fluency: Framework and foundations, and AI capabilities and limitations. "Start here" has three: Claude 101, Getting started with Claude, and Explore what Claude can do for you.

**What are the four Ds in the 4D framework?**
They are Delegation, Description, Discernment, and Diligence. The framework is taught in AI Fluency: Framework and foundations.

**Which offering covers what large language models cannot do?**
AI capabilities and limitations does. Its purpose is to give the learner an accurate mental model of both sides, what these models are able to do and what they are not.

**What topics does AI capabilities and limitations include?**
There are five: next-token prediction, knowledge, working memory, steerability, and context limits.

**Someone asks where to learn about Discernment and where to learn about context limits. Is it the same place?**
No, although both are in "Build your AI fluency." Discernment is one element of the 4D framework, so it belongs to AI Fluency: Framework and foundations. Context limits are one of the topics of AI capabilities and limitations.